**Q: Claude ran a web search while screening my disclosure with `/ip-legal:invention-intake`. So my prior-art search is done?**

It is not. The skill, in the ip-legal plugin of Anthropic's claude-for-legal repository, tells Claude never to do a prior-art search within it. A WebSearch for "does this already exist" is only a credibility check that you could also run yourself. If Claude sanity-checks novelty on the web, it has to say so explicitly, along the lines of "quick web check — the technique was discussed in [X] — this is not a prior-art search, it's context for the screen," and flag the result as `[web — verify]`. The prior-art search remains a separate step.